**We run Claude Sonnet 4.6 at `max` effort today. Must we stay at `max` on Claude Sonnet 5 to keep the same quality?**

**Answer:** Probably not, because effort names (the levels that trade intelligence against token spend) don't line up one-to-one across the two models. A rough mapping for migration looks like this:

| Claude Sonnet 4.6 | Comparable intelligence on Claude Sonnet 5 |
|---|---|
| `high` | `medium` |
| `max` | `high` |

By that guide, Claude Sonnet 5 at `high` is comparable to what you get now, and a team on Claude Sonnet 4.6 at `high` could look at `medium`. The mapping is approximate. When you benchmark the two models, pair the runs by the thinking length you observe, not by the effort name.